Before approving a storage change for a plant-care advice app, an engineering manager wants a plain list of consequences. The change uses the Admin API to detach a Claude workspace from the company's bucket, which serves as customer-owned storage for Enterprise Frontier Safeguards (EFS, in beta).

The outcome depends on which `inference_data_privacy` fields become `{"type": "internal"}`.

Setting `safeguards_storage` to `internal` takes the workspace out of EFS, so this is more than a change of location. After the change takes effect, the workspace's new Sealed Safety Data goes to Anthropic-managed storage. The exception is a workspace that returns to Legacy Zero Data Retention (ZDR).

Setting both `safeguards_storage` and `transcripts_storage` to `internal` also ends the other deliveries: the bucket gets no more Transcripts or Safety Case files from that workspace.